A process improvement consultant is setting a target for a client who wants to automate document review. The client asks how ambitious the speed goal should be, and the consultant looks for a company that stated its own bar out loud.

AES, a global energy company, offers one. When it chose Claude on Google Cloud to automate safety audits, performance was a critical factor, according to Anthropic's case study. Dr. Marwan Sherri, Data Scientist at AES, stressed both speed and accuracy: "Claude is accurate and quick. We need this process to be 100 times faster than a human." The figure of 100 times is the requirement that Sherri stated for AES's audit process, and the description of Claude as accurate and quick is his own assessment. The consultant can quote both as AES's view when discussing what the client should aim for.